For the wall screen at a ticketing company, Andre is building a view-only board of every waiting line in Zoom Contact Center: who staffs it, who supervises it and when it is open. He asks whether opening times force him to request a second permission.

For business hours and closures, one classic OAuth scope (a named permission with associated APIs) already reaches them. The Zoom plugin's classic scopes reference in anthropics/knowledge-work-plugins shows `contact_center_queue:read:admin` covering listing and getting queues; listing queue agents, supervisors, templates, dispositions and disposition sets; getting a queue's operating hours; getting inbox access queues; and listing a queue's scheduled callbacks availability. It also covers List business hours, Get business hours, List closures and Get a closure set. Those four APIs appear under `contact_center_operating_hours:read:admin` too, so Andre's board finds them associated with the queue scope he is already requesting.